**Design note: three Claude Code variables that need care in a shared settings file**

Our team keeps Claude Code configuration in settings files, where environment variables sit under the `env` key. Three controls depend on where they are placed or on which version reads them.

**claude.ai MCP servers.** For logged-in users, Claude Code fetches the MCP servers from claude.ai by default. The environment variable that stops this is `ENABLE_CLAUDEAI_MCP_SERVERS`, and the stopping value is `false`:

```bash
export ENABLE_CLAUDEAI_MCP_SERVERS=false
```

From a settings file, the right control is the `disableClaudeAiConnectors` setting instead. Decision: use the variable in shells and the setting in files.

**Detailed beta tracing.** This beta adds span attributes that carry content, plus the `claude_code.hook` span. It starts when `ENABLE_BETA_TRACING_DETAILED` is `1` and `BETA_TRACING_ENDPOINT` points to an OTLP/HTTP collector. Neither variable has any effect in project settings or local settings, where Claude Code ignores them. Interactive CLI sessions have one more condition, which is that the organization is on the allowlist for the beta. Decision: keep both variables out of project and local settings, and confirm allowlisting before expecting traces from interactive sessions.

**Feature-flag fetching.** Two names turn it off. The older one, `DISABLE_GROWTHBOOK` set to `1`, requires v2.1.124 or later and has not stopped working. The replacement, `CLAUDE_CODE_DISABLE_FEATURE_FLAGS`, requires v2.1.319 or later and is preferred. The exception is a configuration that some machine on v2.1.318 or earlier also reads. Decision: stay with `DISABLE_GROWTHBOOK` while such machines remain, and rename once every machine runs v2.1.319 or later.